**Two farm services that should not share one class**

An agricultural software team has two TypeScript services that call Claude through Amazon Bedrock. The crop-report writer uses the `InvokeModel` API on the `bedrock-runtime` endpoint. The irrigation chatbot targets the `bedrock-mantle` endpoint. A developer tidying the repository wants both to use a single client class.

The two services can share a dependency, because the Anthropic TypeScript SDK ships both Bedrock clients in one package:

```bash
npm install @anthropic-ai/bedrock-sdk
```

The class, however, follows the endpoint. The crop-report writer needs `AnthropicBedrock`, the client for `InvokeModel` on `bedrock-runtime`. The irrigation chatbot needs `AnthropicBedrockMantle`, the client for `bedrock-mantle`. A shared setup module should therefore select the class according to which endpoint each service calls.